Choosing the right model for the right use case is a requirement for GitLab, because the company's AI-powered use cases run across the entire software development lifecycle. That need is why GitLab's Taylor McCaslin, Group Manager of Product, Data Science AI/ML, called Anthropic's Claude model family approach "a huge advantage" for the team. The remark appears in Anthropic's customer story about GitLab's DevSecOps platform.